An independent game developer is deciding whether to add a music tool to Claude and first wants to know what comes with it and which outside service it talks to.

For the Music Generator plugin in the Claude marketplace, the answer is two components. The first, Music Generator Megascenes, connects to megascenes.com. The second is midi-arrangement-megascenes, which is used when a person wants an instrumental arrangement of MIDI notes that they supply.

Both pieces point to MegaScenes, which is also where the plugin's output goes. Music Generator turns explicit MIDI notes into an instrumental audio file with a chosen instrument and saves it in the user's MegaScenes library. If the developer decides to go ahead, the plugin's marketplace listing has an "Add to Claude" link.